The import wizard brings claude.ai history into Claude Desktop on 3P, the desktop app on a third-party inference provider:

1. Go to Settings > Import & export and click "Import…".
2. Click "Sign in to claude.ai…", choose your work organization in the browser, and click "Authorize."
3. Back in the app, click "Fetch export," then "Continue."
4. In the Cowork & Code step, choose how far back to include local sessions, or skip it.
5. Click "Import" in the Review step.
6. If a Duplicates step appears, choose "Merge into existing" or "Keep separate" for each project.